**Q: Our agency just got a records request, and the date range includes the months when staff were still using Claude in the browser. Who do we go to for that?**

Go to your Anthropic representative. A legal hold or records request that covers Claude for Government Web, the retired web app that agencies used before moving to Claude Desktop, is handled through that contact. Don't expect to assemble the material yourself. Administrators can't export users' web app conversations, and neither the Compliance API nor the Analytics page in Claude for Government includes activity from the web app. The Claude for Government Web import, which each user runs to copy their own conversations and projects, isn't a complete record either.